A craft brewery's supply agent runs on Claude Managed Agents, and its developer is building a spreadsheet to show what the same work would cost if repeated context were paid in full each time. He is unsure how to treat output and the few enormous prompts.

Claude Managed Agents applies prompt caching itself, so Anthropic's estimate compares two prices for the same recorded requests, not two settings. The uncached side charges every input token at the input price. The cached side prices each session alone: each request's prior prompt as a cache read, its new tokens as a 5-minute cache write. Output tokens stay unchanged.

Each request is priced for its own prompt length on both sides. In Claude Haiku 5.5's October 7, 2026 run, the 87 requests over 100,000 tokens paid the higher long context prices in both totals. Dividing uncached by cached gave 1.7.